# Annotated request log: a bicycle-repair chat that adds a photo

The log follows a chat application that uses message threads, a beta feature through which the Claude Messages API holds a conversation server-side between requests. All four calls go to `POST /v1/messages` with the beta header `message-threads-2026-08-12`. The labels A and B stand for response `id` values.

```text
1  thread: {"type": "create"}
   sends:  messages (all), system, tools
   result: message with id A

2  thread: {"type": "continue", "previous_message_id": "<A>"}
   sends:  one new user message (text)
   result: message with id B

3  thread: {"type": "continue", "previous_message_id": "<B>"}
   sends:  one new user message with the chat's first image
   result: 404, error.details.error_code = "thread_not_found"

4  thread: {"type": "create"}
   sends:  messages (all, photo included), system, tools
   result: message with a new id
```

**Call 1** is a create request. The API files the conversation, along with Claude's answer, under A.

**Call 2** is a continue request. The body has no `system` key and no `tools` key; either one would produce a 400, and a `null` value counts as sending it. A has now had its single continuation, so the next call names B.

**Call 3** fails without a stated reason. A first image in a conversation that had none is content the stored conversation cannot take, which fits this case. An expired thread, or a previous turn that the API never stored, would have returned the identical error.

**Call 4** is the replay. Before sending it, the application checked that `error_code` was `thread_not_found`, because a 404 for an unknown model has nothing to do with the thread. It then rebuilt the request from its own transcript and restored `system` and `tools`. The chat goes on from the `id` that call 4 returned.